How fast can a library digitization project push scanned catalog text through Claude for cleanup? The developer has been finding out by trial, raising the number of simultaneous requests a little each night and seeing what happens.

The actual numbers can be looked up. On June 27, 2024, the Developer Console added a Rate Limits tab that shows the current API rate limits. It is at https://console.anthropic.com/settings/limits. The developer can read the limits there and pace the catalog job to stay within them.

One later change matters when planning the pace. On November 20, 2024, Anthropic updated the rate limits for the Messages API, replacing the tokens per minute limit with separate input tokens per minute and output tokens per minute limits.